Keeping the credentials it was built with is standard for a C# client that reaches Claude through a cloud platform: Bedrock, Bedrock Mantle, Foundry, Google Cloud, AWS or `AnthropicVertexClient`. For releases depending on v13 of the `Anthropic` package, passing `AuthToken` or `ApiKey` through `WithOptions` leaves authentication as it was. An application on the AWS client that needs a second key should build a second `AnthropicAwsClient` and set that key as `ApiKey` in `AwsClientOptions`.